**Comparing each member's spend with their limit on the Claude Platform**

An administrator who wants to set each member's period-to-date spend beside that member's effective spend limit can get both from one Claude Platform Organization API endpoint. A `GET` request to `/v1/organizations/spend_limits/effective` lists the two values for each member of the organization. The operation behind that path is named List Effective Spend Limits.